Field crews at a land-surveying company copy parcel records out of a job database into Claude, run a coordinate converter in a terminal, paste the output back, and then ask a separate chat to proofread the report. A developer wants to remove those three detours.

Each one matches a component type in a Claude Enterprise plugin, the package that extends Claude for an organization's members. The database detour calls for an MCP server, a Model Context Protocol connection from Claude to tools and data in another system. The converter fits a CLI, which is a command-line program that the plugin lets Claude run. Proofreading fits an agent: a helper assistant with its own instructions, to which Claude can hand part of a task.

Because a plugin accepts any combination of components, the developer can package the three as one.